**Q: Since Claude's code execution sandbox is a throwaway container, I assume nothing is kept afterward and it counts as zero data retention. Correct?**

No. The code execution tool on the Claude API, which lets Claude run Bash commands and work with files in a sandboxed container, is not eligible for zero data retention (ZDR). Container data is retained for up to 30 days. Running inside a sandbox doesn't mean the contents disappear when the response comes back, so treat 30 days as the upper bound on how long the container's data is kept.